**My MCP server needs a name, an email and maybe an age. Do I have to ask three separate times?**

No. One form mode elicitation request in the Model Context Protocol (MCP, specification 2026-07-28) can gather several fields. List each as a property of `requestedSchema`, the JSON Schema describing the expected response, and mark the mandatory ones in `required`:

```json
{
  "method": "elicitation/create",
  "params": {
    "mode": "form",
    "message": "Please provide your contact information",
    "requestedSchema": {
      "type": "object",
      "properties": {
        "name": {
          "type": "string",
          "description": "Your full name"
        },
        "email": {
          "type": "string",
          "format": "email",
          "description": "Your email address"
        },
        "age": {
          "type": "number",
          "minimum": 18,
          "description": "Your age"
        }
      },
      "required": ["name", "email"]
    }
  }
}
```

Here `age` is optional and has a minimum of 18. When the user accepts, the client returns the values together in `content`:

```json
{
  "action": "accept",
  "content": {
    "name": "Monalisa Octocat",
    "email": "octocat@github.com",
    "age": 30
  }
}
```

The schema has to stay a flat object, because nested structures are not supported.